**Synthflow and Its Connector for Claude**

Synthflow is a service for building and operating AI voice agents, meaning agents that make and take phone calls. Its connector appears in the Claude marketplace under the tagline "Build and manage AI voice agents from chat." The listing describes the connector as bringing a user's Synthflow workspace into their AI assistant, so that the agents can be handled from a conversation.

The listing names five kinds of work that become available inside the assistant:

1. Creating and configuring voice agents.
2. Managing the actions of those agents.
3. Organizing knowledge bases, phone numbers and contacts.
4. Reviewing calls and analytics.
5. Running agent simulations.

The second item covers five types of action. These are SMS, call transfers, bookings, custom API calls and data extraction, and the connector can manage each of them for a voice agent.

Access runs in both directions. The connector reads the data in the user's Synthflow workspace, and it can also make changes there on the user's behalf. Reviewing calls and analytics is a matter of reading, while creating an agent alters the workspace. For operations that destroy something, the listing states that "destructive actions like deletions are clearly marked and confirmed." The word "actions" carries a different sense in that sentence: it refers to operations that the connector performs on the workspace, rather than to the SMS, transfer, booking, API and extraction actions that belong to a voice agent.